**Giving each worker the whole picture**

For better context, workers in the Claude Cookbook orchestrator-workers recipe receive both the overall task and their own specific instructions. The Python code passes the user's request as `original_task`, the planned subtask as `task_type` and `task_description`, and the context dictionary as additional template variables. After Claude answers, only the text inside the `response` XML tag is kept.

```python
worker_input = self._format_prompt(
    self.worker_prompt,
    original_task=task,
    task_type=task_info["type"],
    task_description=task_info["description"],
    **context,
)
worker_response = llm_call(worker_input, model=self.model)
worker_content = extract_xml(worker_response, "response")
```

This block is the second step of `FlexibleOrchestrator.process()`.